"We already have a workspace resource in this repo, so can't Claude's Slack instructions go there?" asks a new hire at a pet-sitting marketplace, pointing at an `anthropic_workspace` block.

The shared word is misleading. In the `anthropics/anthropic` Terraform provider, `anthropic_workspace` manages a Claude Platform workspace, and it is unrelated to Slack or Claude Tag.

Claude Tag settings for a whole Slack workspace belong to `anthropic_beta_claude_tag_slack_workspace`. That resource takes the workspace's Claude Tag ID, which begins with `slws_`, in `id`, and it requires a `settings` argument. It depends on the Claude Tag API, which is in beta and open to Claude Enterprise organizations only. The new hire should leave the existing block alone and add the Slack resource, remembering that its first apply clears any of `enabled`, `instructions`, `model`, `environment_id` and `guest_policy` that the configuration omits.